**Get Chat Project Usage, Get Connector Usage and Get Skill Usage**

Get Chat Project Usage, Get Connector Usage and Get Skill Usage are analytics endpoints of the Claude Platform Organization API. Each reports on a given day, and each uses cursor-based pagination:

```
GET /v1/organizations/analytics/apps/chat/projects
GET /v1/organizations/analytics/connectors
GET /v1/organizations/analytics/skills
```

In that order, they return per-project activity for chat projects, per-connector usage and per-skill usage. Only the project endpoint sits under the `apps/chat` segment of the path.